One morning the fitness studio chain's class-roster tool stopped answering in Claude, and the developer spent an hour learning whether a colleague had changed a credential or retired the whole connection. He would rather have been told when it happened.

For a Claude Enterprise MCP tunnel, the Compliance API records these changes if it is turned on. Three activities cover them, and each deserves an alert:

- `tunnel_token_minted`: a token was created
- `tunnel_token_revoked`: a token was revoked
- `tunnel_archived`: a tunnel was archived

The two token activities apply to either kind of token, meaning the connect token that authenticates the tunnel client's outbound connection and the setup token that you revoke after setup. An unexpected creation is worth investigating, because someone with only a connect token can divert your requests. Keep scheduled checks of the tunnel's certificate authorities as well.